Two hundred employees at a landscape design firm use Claude through a Claude Enterprise organization. The firm's Owner has an Azure key ready and thinks of adding it over lunch as a quick experiment.

An experiment belongs in a separate organization. Adding a customer-managed encryption key (CMEK) on Claude Enterprise is permanent, and it turns off or changes some features for every user. When the firm is ready, the place to go in claude.ai is **Organization settings**, then the **Data and privacy** page (`https://claude.ai/admin-settings/data-privacy-controls`), and then **Encryption keys**. Click **Add key**, enter a **Display name**, and select **Azure Key Vault**. In that same dialog, tick the checkbox confirming you have read the CMEK documentation, and only then click **Continue** to enter the key details.